**Where the task checklist went**

Callum teaches a coding bootcamp and liked projecting Claude Code's running checklist so students could watch a job being broken into steps. After an update, a session on Opus 4.8 no longer produced one, and he began asking Claude to write its plan into a text file.

The checklist came from Claude Code's todo/task-tracking tools: TaskCreate, TaskGet, TaskUpdate, TaskList and TodoWrite. In Claude Code 2.1.233 (August 14, 2026), these tools became unavailable on Opus 4.8, Sonnet 5, Fable 5, Mythos 5 and newer models.

An environment variable brings them back. Callum sets it before class and then launches Claude Code:

```bash
export CLAUDE_CODE_ENABLE_TODO_TOOLS=1
```

With that in place, the tracking tools are available again on those models.